**Rank these for a Claude API cost estimate: my memory, the client's word, analytics data, the price list.**

From best to worst:

1. Anthropic's live Pricing page, fetched now.
2. Realized rates derived from the Usage and Cost Analytics API, by dividing `GET /v1/organizations/analytics/cost` amounts (cents) by the matching token counts from `GET /v1/organizations/analytics/usage`. Use these when the Pricing fetch fails.
3. Current rates supplied by the account's owner, when those reports aren't available.
4. Your memory, as a last resort.

A remembered rate is not a source for any Claude model. It may appear only if the other three are unavailable and the client still wants a number. In that case, label it "unverified - from memory" in every place it appears.